**Permission policies and the model and MCP server lists**

A permission policy in the Enterprise Admin Console holds Claude Desktop 3P settings for one group. For the model list, the policy can narrow the organization-wide list but can't add to it. The same limit applies to managed MCP servers: a policy can select fewer of them, never extra ones. One distinction applies to models, since a policy that has its own connection also has its own model list.